Finding out which container templates already exist before adding another takes two requests to one URL in Claude Managed Agents (beta). Reading the existing environments is a paginated call controlled by `limit` and `page`, so a long list may need more than one request. Adding a new environment goes to the same address with a different method. That address is `/v1/environments`: `GET` for listing, `POST` for creating.